Volunteers at an animal shelter type intake notes in a hurry. Some mention the dog's age or microchip number and many don't, so the developer left those fields out of the schema's `required` list and wonders whether that's the safest design.

For structured outputs on the Claude API, the good practice on any model, to avoid losing values, is to make every property required and allow `null` where the note might lack the value. A type list expresses this; OpenAPI's `nullable` keyword returns a 400 error.

```json
{
  "type": "object",
  "properties": {
    "name": { "type": "string" },
    "age_years": { "type": ["integer", "null"] },
    "microchip": { "type": ["string", "null"] }
  },
  "required": ["name", "age_years", "microchip"],
  "additionalProperties": false
}
```

One caution applies to Claude 5.5 and earlier models: there, properties that allow `null` count toward the limit on union types.